Tom keeps the books for a family-run auto parts shop. When he hears that the plan is an emailed file once a day instead of a live link to the inventory system, it sounds to him like settling for second best.

The build-connector skill in Anthropic's small-business plugin disagrees. Its discovery guide says of a scheduled export, meaning a report or CSV that a system sends out on a timer, "This is not a lesser option." It has no tokens to expire, no rate limits, no vendor API changes and no per-task bill. For a once-daily need like Tom's, the guide says it is often strictly better than a live integration.

The guide also names two weaknesses: latency, and a quiet failure mode. Section 3 of the skill's `paths.md` file covers the setup and a staleness check.